I started rewriting my imports to `com.anthropic.models.beta.messages` because I assumed Claude's strict tool use was a beta thing in Java. Halfway through now. Should I finish?

If strict tool use was the only reason, revert. The feature is non-beta in the Anthropic Java SDK: requests go through `client.messages()`, and the two types involved are `Tool` and its nested class `Tool.InputSchema`. The `BetaTool*` classes in the beta package aren't needed for it.

While undoing the change, look closely at `MessageCreateParams`. Both `com.anthropic.models.messages` and `com.anthropic.models.beta.messages` define a class by that name, and the import has to match the client path you call. For `client.messages()`, that is the one in `com.anthropic.models.messages`.